Less than 30 minutes, down from a full day, is the production time reported for operational reports at a nonprofit with more than 65 locations. The faster reports come with recommended actions, trend analysis and benchmarking across sites. Site managers can put the time they recover toward community relationships and programs. The result was achieved with Claude at YMCA South Australia and appears in its Claude case study.